Drawing a waterfall chart for a podcast-transcription agent, a developer places each tool call strictly after one model request and before the next. Some bars collide, and she suspects bad timestamps.

Her agent is a Claude Managed Agents session with async tools, a combination that supports OpenTelemetry spans (timed units of work arranged as parents and children in a trace). Managed Agents is in beta under the header `managed-agents-2026-04-01`. For a call that the API runs, the span is a child of the turn span in which the call runs, and it can overlap model requests. A turn span covers one period of `running`.

The chart should nest each such call under its parent turn span and let call bars sit alongside model-request bars. An overlap between the two is permitted behavior and doesn't indicate a timestamp error.